# Design note: dividing work among three Claude Code hook events

**Goal.** Our repository's Claude Code setup should brief Claude on current work, screen tool calls, and cut down on repeated permission prompts. Hooks, the handlers Claude Code runs at lifecycle events, cover all three. Each job goes to a different event.

**Briefing: `SessionStart`.** This event fires for new sessions and for resumed ones. We use it to load existing issues and recent codebase changes, and to set up environment variables. It offers no blocking or decision control, so no screening logic belongs here.

Timing affects what developers see. After someone starts a terminal session or runs `/clear` in one, Claude Code sends their prompt once the synchronous `SessionStart` hooks have finished, which gives Claude the context up front. Anyone who wants to edit the prompt during that wait can press `Esc` to take it back into the input. One risk remains if we ship the briefing as a plugin: when a plugin finishes loading after the session starts, the prompt can reach Claude without that plugin's hook context.

**Screening: `PreToolUse`.** A hook on this event replies through the `hookSpecificOutput` JSON object. It can allow a call, deny it, or escalate it to the user, which suits borderline commands. It can also modify the tool input before execution or add context for Claude. `EndConversation` calls skip this event.

**Prompt reduction: `PermissionRequest`.** This hook also replies through `hookSpecificOutput`, and it allows or denies a permission request on the user's behalf. Two extras come with an allow decision. The hook may modify the tool's input, and it may apply permission rules so the user isn't asked again. We plan to use those rules for routine commands such as linting.